Before migrating his company's long-running tools to the 2026-07-28 revision of MCP, a tech lead named Arjun wants to watch old and new background-job traffic on servers known to work. The MCP Inspector repository ships composable test servers with a tasks config for each protocol era. After cloning the repo and building the test servers, he starts them from the repo root:

```bash
# legacy era
node test-servers/build/server-composable.js --config test-servers/configs/tasks-legacy-http.json

# modern era (2026-07-28)
node test-servers/build/server-composable.js --config test-servers/configs/tasks-modern-http.json
```

Arjun adds each URL printed on stderr to the Inspector and sets the matching Protocol Era. He relies on the printed URL, since a server whose port is taken binds the next free one. On the legacy server he runs a tool with **Run as task** enabled. The modern config serves two tools to call, `modern_task` and `modern_input_task`.